**Q: Hi! Quick sanity check before launch. Our sandbox is self-hosted, so web searches and page fetches leave from our network, and our egress rules filter them, right?**

That assumption is wrong, and it's worth fixing before launch. In Claude Managed Agents (beta), the web tools, `web_search` and `web_fetch`, run on Anthropic's servers even when the sandbox is self-hosted. Your firewall therefore does not limit them.

Limit them with their domain lists instead. Put an allowlist in `allowed_domains` (Java, PHP: `allowedDomains`; C#, Go: `AllowedDomains`) on each tool. For `web_fetch`, list only the sites the agent needs. For `web_search`, list the sites you want results from.